A developer at a landscaping company has Claude producing sample customer enquiries to test a quoting prompt, but he would like those samples to look more like what his customers actually send. The Evaluate feature in the Anthropic Console, announced July 9, 2024, offers a way to steer this. For each variable in a prompt, meaning each input the prompt takes, users can view Claude's understanding of the generation requirements and adjust it. Anthropic describes the purpose as finer-grained control over the test cases Claude generates. So the developer opens the requirements Claude has for the enquiry variable, reads them, changes what doesn't match his needs, and has Claude generate test cases again.